**Three ways to see what a page rendered**

Before choosing selectors, Claude needs to see what a web app has rendered. A picture of the whole page, the page's content and a list of every button each give that view. In the webapp-testing skill from Anthropic's anthropics/skills repository, the Playwright calls for these are, in order, `page.screenshot(path='/tmp/inspect.png', full_page=True)`, `page.content()` and `page.locator('button').all()`.

```python
page.screenshot(path='/tmp/inspect.png', full_page=True)  # full-page screenshot
content = page.content()                                  # page content
page.locator('button').all()                              # all buttons
```